**Three steps or four for an EFS bucket on Google Cloud**

Working entirely in the Claude Console, you set up customer-owned storage for Enterprise Frontier Safeguards (EFS, beta) in three actions that end with a test. Using the Admin API takes four, opening with an API registration and closing with an API activation. The download and the apply are common to both. What gets applied builds your Google Cloud bucket, its key, custom roles and the grants Anthropic's accounts need, and prepares space for Transcripts and Safety Cases. It is the Terraform file, and only the Claude Console supplies it.